To see how much of an organization's token usage fell in the `200k-1M` pricing tier and how much in the `0-200k` tier, group the Claude API's beta Get Token Usage By Dimension report by context-window tier. Some usage, code execution for example, has no tier and can appear with a null value. The field in each row's `group` object and the `group_by[]` value share the name `context_window`.

```
GET /v1/organizations/analytics/usage?starting_at=2026-03-01T00:00:00Z&group_by[]=context_window
```